**I built a Claude Code plugin I'd like the whole company to use, but our IT admin is swamped. Am I stuck until they have time?**

You can go ahead without them. A company-wide rollout normally involves three parties: you as the owner of the plugin marketplace (the `marketplace.json` catalog listing the plugin), an administrator who controls managed settings, and each person who uses Claude Code. The administrator is optional. Without one, every person adds the marketplace and installs the plugin themselves, for example:

```
/plugin marketplace add your-org/your-marketplace
/plugin install code-formatter@your-marketplace
```

For a private git repository, each person also needs read access, with credentials already stored on their machine.